One default-effort run on August 26, 2026, supplies a data point in Anthropic's comparison of Claude models on coding tasks. Counted over 478 problems from Anthropic's SWE-bench Pro subset, each solved task cost $1.19 USD and the share solved was 92.3%. The cost is expressed per solved task, not per token. The model measured in that run was Claude Fable 5.1.